run-interactive-session is a skill in the Testing plugin, which is listed in the Claude marketplace and connects Claude to the Kobiton mobile testing platform. The skill performs interactive testing on Kobiton devices using natural language. It translates what the user intends into CLI (command-line) commands. These include WebDriver actions, such as finding elements, typing, clicking and swiping, and device operations such as adb shell.